An FDA Pre-Sub (Pre-Submission meeting), biostatistician review and IRB approval are still required after a protocol has been generated, and the user is told so when the run ends. The same message recaps the intervention name, whether it is a device or a drug, the indication, and the design, sample size, endpoints and duration. Completed steps, the saved waypoint files and the final file's location appear too. This message is the Final Summary of the clinical-trial-protocol-skill from the anthropics/life-sciences repository.